**I'm used to filling `tools` with dicts containing `input_schema`. Same thing for the Python tool runner in the Claude SDK?**

No. With `client.beta.messages.tool_runner()`, a beta client method that runs the tool loop for you, `tools` holds the functions themselves, each decorated with `@beta_tool`. JSON schema dicts belong to the hand-written `client.messages.create()` approach. The call's other arguments are familiar: `model`, `max_tokens` and `messages`. Chain `.until_done()` onto it to get the final message after the loop completes.

```python
final_message = client.beta.messages.tool_runner(
    model="claude-opus-5-6",
    max_tokens=1024,
    tools=[create_calendar_event, list_calendar_events],
    messages=[{"role": "user", "content": "What do I have on March 30, 2026?"}],
).until_done()
```

Here `create_calendar_event` and `list_calendar_events` are two decorated calendar functions, passed by name without quotes or parentheses.